**Extending the Claude Cowork incident review approach**

The customer-facing incident review workflow in Claude Cowork has Claude draft a document from the incident's record, and the work is then saved as a skill. That approach is not limited to one document type. It also covers internal retros, status-page updates and SLA-credit summaries (SLA means service-level agreement). Each of these can become its own skill that the team runs the same way.